**Q: Our MCP Task timed out in Claude Managed Agents, so I launched the job again, and now it has run twice. How?**

The first job probably never stopped. Anthropic's server checks an MCP Task's status until it ends, and in some cases it closes the call with an error result instead. That error only closes the call; the work might still complete on the MCP server. In three cases the MCP server gets no request to cancel at all: the call reaches its time limit (up to 24 hours), the MCP server rejects a status check, or status checks keep failing. Your timeout was the first case. With async tools in the Managed Agents beta, check the job's state on your MCP server before relaunching it.